Before moving its sheet-music cataloging agents off release 0.15.0, an orchestra's IT volunteer searches the team's repository and finds `cma-onprem` in a deploy script, an import line, and an alert rule.

Releases of self-hosted Claude Managed Agents after 0.15.0 use the name `cma-server` in place of `cma-onprem`. Anyone upgrading from 0.15.0 or earlier updates the scripts, imports, and alerts that name a command or an SDK helper package.

The orchestra's stack runs on Docker Compose with a Compose file of its own and several mounted files, so a second change applies. Update the earlier Compose paths for those files, or the new stack doesn't find them. This path change concerns Docker Compose deployments that have their own Compose files or mounted files.